After a merger, a property-insurance firm is moving its claims-sorting service off Google Cloud, and management has not yet chosen between AWS and Microsoft. The service depends on Claude returning JSON with the same fields every time. Will that survive the move?

The capability is structured outputs, and it is offered through the Messages API, on all models, on each of these platforms:

- Claude API
- Amazon Bedrock
- Amazon Bedrock (bedrock-runtime)
- Claude Platform on AWS
- Claude Models on Google Cloud (Anthropic managed)
- Claude Models on Google Cloud (Google managed)
- Microsoft Foundry

Either destination therefore supports sending a schema in `output_config.format`. One streaming detail differs by platform: on Amazon Bedrock and Claude Models on Google Cloud (Google managed), any long string in the JSON can arrive all at once. Claude Managed Agents does not offer structured outputs.